A junior developer installed a missing library, saw no errors, and even imported it successfully in her terminal. When she launches the benchmark, it reports that the library cannot be found.

The τ-bench setup guide for Anthropic's Picking the Right Model workshop explains how this happens. Tools that manage their own environment (`uv`, `poetry`, `hatch`, `conda`) are not interchangeable with tools that mutate whatever environment is active (`pip`, `conda install`). Mixing the two kinds silently installs into the wrong place, and the failure surfaces later as an import error rather than at install time.

The guide's general principle is to install and execute through the same path, and to verify through that path too, since a package that imports in one environment proves nothing about another. If she runs tau2 with `uv run tau2 ...`, she adds the library with `uv add <package>` and checks it this way:

```bash
uv run python -c "import X"
```